# Decision guide: Remote Control or a cloud session for Claude Code?

Claude Code has cloud sessions, and it has Remote Control, which connects claude.ai/code or the Claude mobile app to a session on your own machine. The difference is where Claude runs. A cloud session runs on cloud infrastructure. A Remote Control session runs directly on your computer and works with your local filesystem. These questions show whether Remote Control fits.

**Does the task depend on files on your machine?** If so, Remote Control suits it, since code execution and filesystem access never leave that machine.

**Can the computer stay on?** The web and mobile interfaces only display the local session. Remote Control needs the computer switched on and the `claude` process running. If you plan to shut the machine down, Remote Control cannot carry the work.

**Is your concern only a brief interruption?** A sleeping laptop or a dropped network is handled. Claude Code reconnects by itself once the machine is online again, apart from the cases documented as Remote Control's limitations.

**Do you have an eligible plan?** Remote Control is offered on Pro, Max, Ultra, Team and Enterprise. An API key does not qualify. Team and Enterprise users also depend on an Owner, who has to turn on the Remote Control toggle in Claude Code admin settings (claude.ai/admin-settings/claude-code) first.

**How does Claude Code reach the model?** Remote Control is ruled out if you use Amazon Bedrock, Google Cloud's Agent Platform or Microsoft Foundry. It is also unavailable when you sign in through an enterprise Claude apps gateway.